Swapping Anthropic's `docx` Skill for a Skill your team uploaded leaves the shape of a Claude Messages API request intact. The `container` parameter keeps its structure, the code execution tool remains mandatory, and the execution environment does not change. Only the values in the entry change, such as `type` and `skill_id`. This holds because Agent Skills (folders of instructions, scripts, and resources) from Anthropic and custom Agent Skills are set apart solely by where they come from and how they are managed.